The `organization_ids[]` parameter narrows which organizations the Compliance API remote session list covers. The list, served at `GET /v1/compliance/apps/sessions/remote` to Claude Enterprise organizations, describes sessions such as cloud Cowork and Claude Tag sessions. One request accepts as many as 500 `organization_ids[]` values. Without the parameter, the scope is organization-wide, meaning that the results span each claude.ai organization the Compliance Access Key is able to read.